A rectangle 0.08 inches wide and 0.25 inches tall, filled with the profiled company's brand color, marks a quadrant header on an investment banking company profile slide. The header text sits just to its right in 14pt bold. This accent bar is mandatory for every quadrant header under fsi-strip-profile, Anthropic's skill in the investment-banking plugin of the anthropics/financial-services GitHub repository. In its PptxGenJS example, `E31937` stands where the brand color goes:

```javascript
slide.addShape(pptx.shapes.RECTANGLE, {
  x: 0.3, y: 0.6, w: 0.08, h: 0.25,
  fill: { color: 'E31937' }
});
slide.addText('Company Overview', {
  x: 0.45, y: 0.6, w: 4.5, h: 0.3, fontSize: 14, bold: true, fontFace: 'Arial'
});
```